The Claude Academy course "Claude with Google Cloud's Vertex AI" contains 9 quizzes. Each of its eight topic modules closes with its own quiz, such as the Quiz on prompt evaluation or the Quiz on Model Context Protocol, and the ninth is the Final assessment quiz. After the Final assessment quiz, the course outline lists a completion badge as its last item.